Logging in as an administrator to a trial console for self-hosted Claude Managed Agents takes three actions once the Compose stack is running with the mock sign-in provider. On the same machine as the stack, point a browser at `http://127.0.0.1:8400/`. Click **Continue with SSO**. Then pick the demo administrator, whose name is **alice**. Because the mock provider grants an administrator's token to anyone able to reach it, keep the stack's data disposable.